**Which Claude models support progress updates? I figured it was Opus only.**

Support is broader than Opus. Progress updates, the short notes that Claude writes between tool calls for the person watching an agent, are supported on nine models:

* `claude-fable-5-2`
* `claude-mythos-5-2`
* `claude-fable-5-1`
* `claude-mythos-5-1`
* `claude-fable-5`
* `claude-opus-5-6`
* `claude-opus-5-5`
* `claude-sonnet-5-6`
* `claude-sonnet-5-5`

To display the notes with any of them, use the Messages API, set `thinking.display` to `"updates"`, and send the `thinking-display-updates-2026-08-18` beta with each request, because the display setting is in beta.